A paralegal gets an email saying that the firm now manages Claude Desktop from the Enterprise Admin Console and that he must switch his laptop over himself. The laptop has a managed profile, meaning settings deployed as a macOS configuration profile, a Windows registry policy, or a Linux managed settings file.

The move requires Claude Desktop 2.37337.0 or later and takes three steps:

1. If the profile sets an inference provider or bootstrap keys, he chooses **Log out** from the account menu, then **Or sign in with Claude.ai**.
2. He signs in to the firm's organization.
3. If the app asks **Which organization do you want to work in?**, he chooses the firm's organization. Otherwise, he restarts the app when it asks.

At later launches, the laptop stays on the console's configuration.